**Contextual embedding similarity in brief**

Contextual embedding similarity is an evaluation metric that works on embeddings, which are vector representations of text. One embedding is created for the Claude-generated summary and another for the reference summary. The similarity of the two is then calculated, often with cosine similarity. Higher scores indicate that the generated legal summary captures the semantic meaning and context of the reference, and this holds even if the exact wording differs.